Structured outputs and strict tool use, the Claude API features that involve schemas, place a limit on server-side fallback. Server-side fallback, in beta on the Messages API, normally retries a refused request on another model in the same call. When the request uses either schema feature, it can come back as a refusal with no further fallback attempt. Code that combines one of them with the `fallbacks` field should keep handling a `stop_reason` of `refusal`.